# How to connect and disconnect Link in Claude Duet

These steps apply to Link, Stripe's digital wallet, in Claude Duet. You need a Pro or Max plan in the US and a US payment method, and Claude Duet is a research preview. Link isn't available in Claude, Cowork, or Claude Code for now.

## Connect Link

Skip the connectors directory, because Link has no listing there. It is built into Claude Duet, and that is where you set it up.

1. Select your avatar in Claude Duet.
2. Select the option to connect payments, then choose Link.
3. Sign in to your Link account and approve access.

If you haven't connected Link yet and you ask for something that needs a payment, Claude Duet suggests connecting it at that point.

## Know what the connection shares

After you approve access, Claude Duet can see these details of your saved payment methods:

- the card type
- the last four digits of the card or bank account
- the nickname
- the expiration date

Your shipping addresses are visible to Claude Duet as well. Claude isn't given your full credit card number (also called the PAN) or your full bank account number.

## Disconnect Link

1. In Claude Duet, select your Claude Duet avatar.
2. Select payments, then choose Link.
3. Select "Disconnect."

Both procedures begin at the avatar in Claude Duet, so the place where you add Link is also the place where you remove it.